# Troubleshooting: A RAG Pipeline Sends Claude the Least Relevant Chunk

**Symptom.** An application that uses retrieval-augmented generation (RAG) with the Claude API keeps placing unrelated text in the prompt. The code selects whichever chunk has the highest score, yet that chunk is the worst match for the question.

**Background.** The scores come from the vector database, a specialized database optimized for storing, comparing and searching long lists of numbers. In a RAG pipeline it holds the embeddings (numeric representations) of the document's text chunks. In the pipeline taught in Claude Academy's "Building with the Claude API" course, the database ranks stored embeddings against the query embedding by cosine similarity, which is the cosine of the angle between the two vectors.

**Possible cause.** The score being read is cosine distance, and the code treats it as cosine similarity. Vector database documentation often uses the distance term. The two measures are related by a simple formula:

```
cosine distance = 1 - cosine similarity
```

They therefore run in opposite directions.

| Measure | Strong match | Weak match |
|---|---|---|
| Cosine similarity | close to 1 | lower values, down to -1 |
| Cosine distance | close to 0 | larger values |

**Check.** Look up which measure the database reports. Pay particular attention to zero. A cosine similarity of 0 means the vectors are perpendicular and have no relationship, while a cosine distance near 0 means they are highly similar. Cosine similarity always falls between -1 and 1, with values near -1 meaning the texts are very different.

**Fix.** When the score is a similarity, keep the chunk with the largest value. When it is a distance, keep the chunk with the smallest value, and pass that chunk to Claude with the question.